A board game publisher wants an assistant that checks draft rulebooks for contradictions. Its developer added "never look anything up online" to the instructions and wondered whether a real switch exists. Claude Managed Agents has one per web tool. In the Ruby SDK, the `agent_toolset_20260401` entry passed to `client.beta.agents.create` takes a `configs` array, and two items turn the web tools off:

```ruby
tools: [{
  type: "agent_toolset_20260401",
  configs: [
    {name: "web_fetch", enabled: false},
    {name: "web_search", enabled: false}
  ]
}]
```

Rulebook checking does not need the web, so both stay disabled. Setting `enabled` to true is appropriate only when the job as described needs the web, for example if the publisher later asks for research on public review sites. Broadening the assistant into a general-purpose or open-ended helper is not such a reason: both tools stay off, and the developer tells the publisher how to switch them on.